**I come from traditional ML, so I suspect that endless prompt tweaking can overfit an agent to its evals. Is that a real concern?**

It is, according to Anthropic's forward deployed engineering (FDE) playbook for building agents. Repeated changes to prompts and skills can tune an agent to the eval set rather than to the task it is meant to do.

The playbook's remedy is a held-out set: a group of cases that the team never uses for hillclimbing, its term for iteratively refining agent instructions against a benchmark. The team checks the agent against the held-out cases before each release.